**Will rerunning my notebook pay for embeddings all over again?**

*I restart my kernel a lot. With the `VectorDB` class from the Claude Cookbook's Contextual Retrieval guide, am I re-embedding the whole dataset every time I call `load_data`?*

No. In the September 2024 guide, the Python method `load_data(dataset)` checks two things before it embeds anything:

```python
if self.embeddings and self.metadata:
    print("Vector database is already loaded. Skipping data loading.")
    return
if os.path.exists(self.db_path):
    print("Loading vector database from disk.")
    self.load_db()
    return
```

If embeddings and metadata are already in memory, it returns immediately. If not, it looks for the saved file at `self.db_path`, which is `./data/{name}/vector_db.pkl`, and loads from there. Only when neither check succeeds does it embed every chunk with Voyage AI and save the result to disk. A restarted kernel therefore picks up the pickle file, and you pay the embedding cost once.